# Worked example: first launch on Claude Desktop v2.31226.0 after changing organizations

Consider a developer, Dana, in a third-party (3P) deployment. Her computer moved to a new organization under an earlier release, and `claudeAiImport.automatic3pImport` is configured. This is what her first launch on v2.31226.0 (2026-10-08) could involve.

1. **Her material arrived.** The release extended `claudeAiImport.automatic3pImport` to Cowork artifacts, projects, memory and global instructions, scheduled tasks from Cowork and Code, uploaded plugins and saved skills. Optional plugins she had on were included if they came from the organization's plugins directory or a marketplace served from its gateway's or bootstrap server's own address.
2. **Most of it took effect unprompted.** Memory and global instructions were used at once. A scheduled task, plugin or skill that had been on arrived on, and one that had been off arrived off. Only a brought-over project's instructions waited for her acceptance before new tasks used them. Computers like hers, which moved earlier, could be reached at their first launch on this version.
3. **The model picker was shorter.** Each model that offered 1M and had the preference from `inferenceModels[].prefer1m` or `modelPrefer1mContext` showed as a single entry. Although Dana had picked the standard entry, her new sessions on such a model used the 1M context window, and sessions she had already started kept theirs. Earlier, the preference moved only the starting selection, for the first model only.
4. **Code variables had moved.** Environment variables now lived on saved environments. "This computer" started clean, her machine-wide variables were copied into the environments created for her, and the session's Environment card showed the saved environment she started from.
5. **One option was gone.** Suggested-task cards in the Code tab no longer showed "Send to cloud", which third-party deployments cannot use.